**Claude Tag habits checklist: do I answer for the whole workspace or just one channel?**

Just one channel. The team-habits checklist in Claude Academy's "Introduction to Claude Tag" course is designed to be filled out with a single channel in mind, and your answers describe what you and your team do with Claude in that channel.

The best choice is the channel where your team hands Claude the most work. If you have an engineering channel that gives Claude tasks all day and a social channel that rarely does, pick the engineering one. Your choice carries through to the end, because the message that the completed checklist builds is meant to be posted to Claude in that same channel.